Contacting Anthropic support is the step to take when an organization needs more than 1,000 cron schedules for its agents in Claude Managed Agents. Each of those schedules is held by a resource that starts sessions autonomously, and one organization can have a thousand of them at most. The resource being capped is the scheduled deployment, a beta feature managed through the Deployments API.